Diego has just joined the on-call rotation for an internal agent service, and he wants to see what the system is doing when users complain that it feels slow. He searches the deployment files for dashboards or a monitoring stack.

The service was built from the Kubernetes hosting tier for the Claude Agent SDK in Anthropic's claude-cookbooks repository, where every session gets its own pod. That example's README names observability among the things it doesn't give you: there is nothing beyond what `OTEL_EXPORTER_OTLP_ENDPOINT` gives for free. The `manifests/` directory matches this, since it holds only the namespace, Redis, egress proxy, gateway and network policy files.

Diego's starting point is therefore `OTEL_EXPORTER_OTLP_ENDPOINT` and whatever it already supplies. Any further monitoring that his rotation needs is something his team has to build on top of the example.